Working with customer relationship management (CRM) records from inside Claude involves a group of five named tools. Three of them end in `crm_objects`: `get_crm_objects`, `manage_crm_objects` and `search_crm_objects`. The other two are `query_crm_data` and `search_owners`. All five appear in the tool list of the HubSpot integration for Claude on its Claude marketplace page.